**Connecting Claude to an outside service**

Suppose a developer wants Claude to reach a service that lives outside it. One route is to build a server of their own that makes the connection, using the open standard MCP. The result is an MCP server, which links Claude to outside services. Guidance on this is part of Build with Claude, a collection on Claude Academy.